If the toolset-wide setting says a tool is off and that tool's own entry says it is on, the tool is on. Claude Managed Agents (beta) resolves the conflict in favor of the more specific setting. Within `agent_toolset_20260401`, the setting shared by all tools is `default_config`, and the per-tool entries that take precedence over it sit in `configs`. Below, `bash` is enabled and the other seven tools follow the baseline.

```json
{
  "type": "agent_toolset_20260401",
  "default_config": { "enabled": false },
  "configs": [{ "name": "bash", "enabled": true }]
}
```